`create` is one of four Zoom user-creation actions described in the Zoom plugin's "User and Meeting Creation Chain" guide (anthropics/knowledge-work-plugins). According to the guide, it sends the new user an activation email, and the account activates when the user clicks the link in it. The guide rates it best for standard provisioning. Its example code sends the action and reports the user as pending in the meantime:

```javascript
action: 'create',  // Sends activation email
```
```javascript
status: 'pending'  // User needs to activate via email
```